**Q: Once a Claude project switches to RAG, do I have to work differently? Can I still add images or delete files?**

Working in a RAG-enabled project feels similar to working in a regular one. You can still:

- upload documents, images, and other files as usual
- ask questions about your project knowledge
- reference specific documents or information
- add and remove content at any time

The main difference is that you'll see Claude using a **project knowledge search tool** when it needs to find relevant information in your uploaded content. RAG, short for retrieval augmented generation, is the mode that activates automatically on paid plans (Pro, Max, Ultra, Team, and Enterprise) when project knowledge approaches or exceeds the context window limit.